**Q: I work in security and I'm curious how Smartsheet's security chief got comfortable rolling Claude out to the whole company. What settled it?**

Routing Claude through Amazon Bedrock settled it, according to Ravi Soin, Smartsheet's Chief Information & Security Officer. He said the question was not just which model performed best but "whether we could govern it the way we govern everything else."

In his words: "Routing through Amazon Bedrock meant Claude inherited our existing controls: auditability, data residency, and the access policy as code our enterprise customers already rely on." Soin credited those three inherited controls with making a company-wide rollout something that Smartsheet could stand behind.